**How to prepare a desktop for the Claude computer toolset**

The computer toolset, in beta in the Claude Python and TypeScript SDKs, lets Claude see screenshots and use a mouse and keyboard through a driver you supply. Screen content steers Claude's next action, so a webpage or notification can try to send keystrokes to the wrong window or set off an action with real effects. Complete five steps before using anything other than a throwaway machine.

1. **Isolate.** Give each session a dedicated, minimal-privilege container or VM. Leave out credentials and host mounts, install only the applications the task calls for, and keep the API-calling code outside.
2. **Gate.** Pass a `confirm` callable, the function that approves or refuses each call, to cover actions with real effects.
3. **Remove command entry points.** Terminals, run dialogs, and launchers stay off the desktop unless the task requires one. With keyboard focus on one of them, `type`, `key`, and `hold_key` execute whatever Claude enters, and a click can launch a program. Where one is required, have a person approve keyboard input and clicks, and confine the desktop so a command reaches only as far as the task needs.
4. **Refuse bad input.** Raise `ToolError` (throw it in TypeScript) for input the desktop shouldn't honor.
5. **Distrust the screen.** Window titles and clipboard text count as untrusted too. Never execute or forward such content unchecked.

Step 2 is the only one the SDK applies, and it does so by calling the function you pass. Steps 1, 3, 4, and 5 belong to your driver and deployment.